**Can I give the Claude client a pino child logger so its lines carry a name?**

*Our service shares one pino instance, and I'd like the SDK's output labeled. Bonus if it shows me what was sent.*

A child logger works. Pass it through the `logger` option when constructing the Anthropic TypeScript SDK client:

```typescript
import pino from "pino";

const logger = pino({ level: "debug" });

const client = new Anthropic({
  logger: logger.child({ name: "Anthropic" }),
  logLevel: "debug"
});
```

Here `logLevel: "debug"` sends all messages to pino, and pino's `level: "debug"` keeps it from hiding them.

The bonus isn't available this way. Pino prints only the message text, so request and response headers and bodies won't appear. The SDK's default logger, `globalThis.console`, does print them.